Seeing `uses async tools, which that model does not support` in a 400 response from the Claude Messages API means that the `fallbacks` list needs editing. The request uses async tools (it has the wait tool, a running result, or a late result), and a fallback model can't handle them. Look at each entry. Any model without support is either deleted or exchanged for one that supports async tools. When the list ends up with no model, leave `fallbacks` out of the request.